**Making Claude call one particular tool every time**

A Claude API request can require that a chosen tool be called, whatever the user's message says. Two values are needed: the type `tool` and the name of the tool. Both go in the `tool_choice` parameter, so a Python SDK call that must always trigger a sentiment tool passes `tool_choice={"type": "tool", "name": "print_sentiment_scores"}`. The type alone is not enough, because a tool name is required with it.

Model support is limited. The request works on Claude Haiku 5.5, while the same forced `tool_choice` returns a 400 on Claude Opus 5.5, Claude Sonnet 5.5 and Claude Fable 5.1.